**To save memory I switched from `client.messages.stream(...)` to `stream=True`. I still get the assembled Claude message at the end, don't I?**

You don't, and that is the trade you made. In the Anthropic Python SDK, `client.messages.create(..., stream=True)` returns only an iterable of the stream's events. It uses less memory and does not build up a final message object for you.

`client.messages.stream(...)` is the richer option. It accumulates the response, adds SDK-specific events and gives access to the final message. If your code depends on that completed message, go back to the helper. If handling events one at a time is enough and memory matters more, stay with `stream=True`.